`AnthropicSelfHostedEnvironmentAccess` is one of five managed IAM policies that AWS supplies for Claude Platform on AWS, the Anthropic-operated Claude service that customers reach through an AWS account. The other four are `AnthropicFullAccess`, `AnthropicReadOnlyAccess`, `AnthropicInferenceAccess`, and `AnthropicLimitedAccess`. Together they cover common access patterns. IAM (Identity and Access Management) is how the platform controls access, and its API actions follow the pattern `aws-external-anthropic:<Action>`. The documentation page titled IAM actions for Claude Platform on AWS lists the actions that each of the five policies grants.